A department manager is preparing to introduce an AI tool to colleagues who doubt it will help them. He has booked a room for a polished demonstration and is asking himself whether that will change any minds. One company's experience points elsewhere. Thomson Reuters piloted Claude Cowork with Claude Enterprise across teams that don't typically build software, and according to Anthropic's guide "Deploying Claude across your organization," the skeptics there converted not after a demo but after a couple of hours of running real workflows. In that pilot, non-developers worked with documents and data they already used every day. If the manager follows the Thomson Reuters pattern, he would give the doubters a couple of hours to run their own real work in Claude Cowork instead of relying on the presentation.